An ended Claude Code sign-in to an Enterprise Admin Console organization has no fallback provider. Claude Code doesn't switch to the developer's own cloud provider account, or to a provider or key in managed settings that name the organization, so it doesn't start on computers that have those either. A scheduled job or CI job running under that developer's sign-in can't start Claude Code once the sign-in has ended. Versions before 2.1.336 differ: they refuse at most one start and can then start without the organization's connection, meaning its provider or gateway.